An appliance maker's platform team has drafted a company-wide freeze: every Claude integration, from the manual-search bot to the warranty-email drafter, would pause so that all of them could change data-handling setup on the same night.

No freeze of that size is needed to adopt Enterprise Frontier Safeguards (EFS), the beta that provides Zero Data Retention (ZDR) with customer-owned storage. On Claude Platform, EFS is turned on one workspace at a time. Enabling it for the manual-search bot's workspace leaves the others unchanged, including any on Legacy ZDR. The unit of planning is therefore the workspace, and everything inside an enabled one is affected. An exception in method applies to organizations with Legacy ZDR on Claude Platform on AWS or Claude Models on Google Cloud (Anthropic managed): they create a new workspace and select **Enterprise Frontier Safeguards** while creating it.